User management in the Claude Admin API is the group of endpoints through which a Claude Enterprise (claude.ai) organization handles its people in code. For members, it can list them, look one up by email address, change a role, remove someone, or sign someone out everywhere while keeping their membership. That sign-out action is in beta. The same endpoints send and withdraw invites, manage the enterprise's groups along with who belongs to them, and read the organization's custom roles. Custom roles can only be read here, not edited.